**Getting a plan of action from Claude Code**

Suppose a team wants WebP conversion in its image upload pipeline and first needs three answers: where the conversion belongs, whether new dependencies are required, and how to approach the work. A developer can type "I need to add WebP conversion to our image upload pipeline. Figure out where in the pipeline it should happen, whether we need new dependencies, and how to approach it." The result is a plan of action, built from reading relevant files and some web searches. The Claude Code feature suited to this prompt is plan mode, which blocks file edits.